**`tickets___search_tickets` as a `configs` entry name**

`tickets___search_tickets` is the name that an AgentCore Gateway gives the `search_tickets` tool on a target named `tickets`, a target being what sits behind the gateway. To configure that tool in Claude Managed Agents on Amazon Bedrock (beta), the entry in the MCP toolset's `configs` (C#, Go: `Configs`) has to use this full name, with its three underscores. An entry for an MCP tool applies only if it has the tool's exact gateway name, so one named just `search_tickets` wouldn't apply to this tool.